**An oldest-first inventory of organizations**

The following response lists organizations in order of creation, earliest first, with pagination fields after the array:

```json
{
  "data": [
    {
      "uuid": "91012d09-e48b-438e-a489-1bebfd8fa6f9",
      "name": "Acme Engineering",
      "created_at": "2025-06-01T10:00:00Z",
      "organization_type": "claude_enterprise"
    }
  ],
  "has_more": false,
  "next_page": null
}
```

It is the shape returned by the Claude Compliance API's List organizations endpoint. To get it, send a GET request to `https://api.anthropic.com/v1/compliance/organizations` with the headers `x-api-key: $ANTHROPIC_COMPLIANCE_ACCESS_KEY` and `anthropic-version: 2026-10-21`. The results span all organizations covered by that Compliance Access Key.